`client.organization.users.list` is the Python SDK method that lists the members of a Claude Enterprise organization through the Admin API, newest first.

```python
client = anthropic.Anthropic()

users = client.organization.users.list(limit=20)

for user in users:
    print(f"{user.id}: {user.email} ({user.role})")
```

The response holds a `data` array plus `has_more`, `first_id` and `last_id`. Every entry in `data` has a `type` of `"user"`, an `id` such as `user_01AbCdEfGhIjKlMnOpQrSt`, and the fields `email`, `name`, `role` and `added_at`.